Agent Proxy, which signs Claude Tag's requests on a federated AWS connection, reads the AWS service and the signing region from the hostname. Apart from certain services that it signs with no region, the region must be the last label before `amazonaws.com`:

```
service.region.amazonaws.com
my-bucket.s3.us-east-1.amazonaws.com
api.ecr.us-east-1.amazonaws.com
```

A hostname with no usable region is fixed by using the service's regional endpoint (for S3, also `bucket.s3.region.amazonaws.com`) and making sure that host is in the connection's **Allowed hosts**.